# Runbook: failures that remain after the servers are up (self-hosted Claude Managed Agents, Kubernetes)

Ready servers don't prove that a rollback or restore is finished. These two checks cover environment keys and existing sessions.

## Helm reports failure with ready servers

After startup, a Job validates each environment's key against the database. A restored database doesn't contain any key that was created after the backup, and that makes the Job, and so `helm upgrade`, fail.

1. In a second terminal, put the name of the server's Deployment in `$server`.
2. Look up the environment's name under `environments` in the server values file.
3. Start the server's `helm upgrade` again, and read the Job's log before Helm stops waiting:

```bash
kubectl -n cma-server logs job/$server-environment-<environment-name>
```

4. Act on the result. `Secret {namespace}/{name} records key {key}` calls for `kubectl -n <namespace> delete secret <name>`. Any other error means that you keep the Secret and correct that error.
5. Run `helm upgrade` a final time. A deleted Secret comes back holding a new environment key.

## Users report broken sessions after a rollback to 0.16.x or earlier

Tell them to open a new session, since these older releases can't always pick up one that the newer release handled. The error type says whether the earlier session is recoverable:

| Error | Message | Outcome |
|---|---|---|
| `model_request_failed_error` on every turn | Claude API: `The block is bound to a different conversation`. Other providers: `the model request failed with status 400` | Can continue after your next upgrade |
| `unknown_error` | | Ended, can't continue |